Members of a Claude Enterprise organization get emails from Anthropic about new features, tips, and occasional offers, all meant to help them get more from Claude. An organization that wants to stop or resume these messages uses the switch called "Email updates from Anthropic." Its default position is on. Account, security, and billing emails are a different kind of message and keep arriving in either position.